Per-attempt cost on Anthropic's internal agentic-coding benchmark is calculated at list prices, the way a customer's organization is metered. For every agent-loop request, the prior prompt counts as a cache read and the new tokens count as a 5-minute cache write, based on the runs' own usage records. Advisor calls, in which the working model consults a second model, use no cache and are priced from their recorded tokens.